An engineering manager wants to compare her team's pay with the market from inside Claude, and she asks a colleague in HR whether she can do it herself. The colleague points to the Ravio MCP in the Claude marketplace.

Ravio's listing says that the Ravio MCP securely connects Claude to Ravio's compensation benchmark data, and that it does so alongside the user's own pay and salary bands, the pay ranges a company sets for its roles. That pairing of market data and company data is what the manager is after.

Access depends on two conditions, though. The Ravio plan must be a paid one, and the user must hold one of four roles on it: Admin, HR, Market Analyst, or Recruiter. If the manager holds none of those roles, she does not meet the requirement, while a colleague with the HR role on a paid plan does.